The minimal iframe configuration in the Zoom plugin's Web SDK Embedding guide, written for Claude users embedding a Zoom SDK page, sets two attributes besides `src`. Its `allow` attribute lists camera, microphone and display-capture. Its `sandbox` attribute lists allow-scripts, allow-same-origin and allow-forms.

```html
<iframe
  src="https://your-zoom-app.com/meeting"
  allow="camera; microphone; display-capture"
  sandbox="allow-scripts allow-same-origin allow-forms"
></iframe>
```